**Found `RefusalFallbackMiddleware` in a PHP repo that I just joined. What job is it doing?**

That class, from the namespace `Anthropic\Lib\Middleware` in the Anthropic PHP SDK, retries a refused Claude request with a fallback model from the client side. The Claude API has a beta server-side `fallbacks` parameter for the same purpose, and the middleware stands in for it on providers that lack server-side support. Once it is configured, the SDK retries `->beta->messages` calls for you, so the application has no retry loop of its own. It is paired with one `BetaFallbackState` object per conversation. Two clients are exceptions: on `MantleClient` (Amazon Bedrock) and `Foundry\Client` (Microsoft Foundry), the developer writes the retry.